The morning after updating a plugin, a contracts coordinator sees a startup message saying the database layout has changed. He fears hours of scan processing are lost and looks for a conversion tool. None exists: the Contract Reasoning skill in Anthropic's Claude for Healthcare plugin has no migration. When a plugin upgrade changes the schema, the skill's local server says so on startup and names the file to delete, which is `~/.claude/data/healthcare/documents/data.sqlite`. The `parsed/` cache, which holds the results of document parsing, can stay. After he deletes that one file, the corpus re-ingests automatically the next time he runs `/contracts` in Claude Code. The step is needed only for upgrades that change the schema; otherwise the skill's state persists across plugin upgrades.